**Claude's own check of a custom connector's origins**

Claude checks the origins that a custom connector's MCP App declares in `frameDomains`, the list of websites its view embeds in an `<iframe>`. If the origins don't pass, the view doesn't open, and Claude shows a message in its place. One refused origin is enough to stop the whole view. Delete that origin from `frameDomains` to fix it. This applies to custom connectors, meaning those added to Claude by URL, for which embedded sites are available to a limited set of organizations and not in every conversation.